Shopify Customer Support by Chatway, a plugin in the Claude marketplace, covers both sales inquiries and order support, according to its listing. On the sales side, it identifies sales opportunities and questions about Shop Pay, discounts and product variants. On the order side, it drafts personalized replies to order, shipping, tracking and refund requests. It does this from Chatway conversations, without direct access to live orders.